# How to archive a Claude API environment with curl

Use this procedure to stop an environment from being used for new sessions when you call the Claude API directly at `api.anthropic.com`. Environments are a beta resource, and the operation is called Archive Environment.

**Step 1: Confirm the environment is finished.** An archived environment cannot be used to create new sessions, so check that nothing you run still depends on starting sessions from it.

**Step 2: Set two shell variables.** Put the environment's ID in `ENVIRONMENT_ID`. The ID is a string that looks like `env_011CZkZ9X2dpNyB7HsEFoRfW`, and it fills the endpoint's only path parameter, `environment_id`. Put your Anthropic API key in `ANTHROPIC_API_KEY`.

**Step 3: Send the request.**

```bash
curl https://api.anthropic.com/v1/environments/$ENVIRONMENT_ID/archive \
    -X POST \
    -H 'Content-Length: 0' \
    -H 'anthropic-version: 2026-10-21' \
    -H 'anthropic-beta: managed-agents-2026-04-01' \
    -H "Authorization: Bearer $ANTHROPIC_API_KEY"
```

**Step 4: Check each part of the command.**

- The method is `POST`, and the route follows the pattern `/v1/environments/{environment_id}/archive`.
- No JSON payload is sent. The `Content-Length: 0` header declares the empty body.
- The `anthropic-beta` header carries the value `managed-agents-2026-04-01`, and it is paired with `anthropic-version: 2026-10-21`.
- The API key travels as a Bearer token in the `Authorization` header. That line uses double quotes so the shell expands the variable.

This exact command applies to `api.anthropic.com`. Claude Platform on AWS and Google Cloud (Anthropic managed) use different URLs and credentials for the same operation.